More than 15 billion data points, together with IDC's research, ground the board-ready analysis of a competitor's acquisition that a market intelligence professional can get from Claude in minutes, a task that previously took hours. IDC Quanta, IDC's technology intelligence platform, was brought into Claude because many IDC customers already work there. Both claims come from IDC's CEO, Lorenzo Larini, as quoted by Anthropic on October 28, 2026.